Load testing is scheduled for next week at a ticket-resale marketplace, and a developer expects a flood of uninteresting events. Her plan is to stop activity recording in Claude Console for the week and fetch anything useful afterwards.

Stopping is possible, but fetching afterwards is not. In a standalone Claude Console organization (one with no parent organization) that doesn't have Enterprise Frontier Safeguards, an organization admin can turn off the **Compliance API** toggle. Activity that goes unrecorded while the Compliance API is off can't be recovered later. Ordinary events from that week would be permanently absent from the Activity Feed, the log of who did what and when.

Two kinds of event are still recorded during an off period: the `org_compliance_api_settings_updated` activity for the toggle change, and Access Transparency events. If any other event from that week might be wanted, the toggle should stay on.